**`Mcp-Method` header (MCP Streamable HTTP)**

`Mcp-Method` is an HTTP header defined by the Streamable HTTP transport of the Model Context Protocol (MCP), revision 2026-07-28. It copies the value of the `method` field from the JSON-RPC body of the POST. The header is REQUIRED on all requests, so a client that leaves it out is not compliant. A tool call, whose body contains `"method": "tools/call"`, carries this line:

```http
Mcp-Method: tools/call
```

A request whose body has `"method": "resources/read"` sends `Mcp-Method: resources/read` in the same way.